An optician has a full day of eye tests tomorrow and cannot tell who is actually coming. Some customers replied to earlier messages and others said nothing. The bookings are in GoHighLevel.

The `confirm-visits` skill, part of the Appointment Booking for GoHighLevel plugin from MakeBox in the Claude marketplace, is built for this. It does three things. It checks which coming GoHighLevel appointments are confirmed, it reads what customers answered, and it sends a short confirmation text to the rest after approval.

A question such as who confirmed is the kind of request the skill is meant for. The optician asks who confirmed for tomorrow, and the texts to the remaining customers go out once he has approved them.